# Decision guide: which origin does a message from another agent carry?

Two tools with similar names let Claude Code sessions message each other, and the TypeScript Agent SDK reports their messages differently in `origin`, the provenance field of a user-role message.

| How the message was sent | `kind` | `subkind` |
| - | - | - |
| Server-side `send_message` tool, used by cloud sessions, and Anthropic servers verified that both sessions are in the same private group of sessions | `task-notification` | `peer-send-message` (Claude Code v2.1.224 or later) |
| Server-side `send_message` tool, not verified that way | `task-notification` | none |
| Cross-session `SendMessage` tool | `peer` | not applicable |

**If `kind` is `task-notification` and `subkind` is missing,** don't conclude that another session sent it. Background events such as a finished task arrive in the same form.

**If `kind` is `peer`,** the message isn't a task notification, and the peer origin fields describe the sender. A `peer` origin covers in-process teammates and subagents as well as cross-session peers, which are your other Claude Code sessions. Cross-session peers require Claude Code v2.1.224 or later on macOS and Linux, while native Windows has a requirement of its own. Such a peer may be on the same machine, or on another of your machines if its message arrives through Remote Control.

**If you need the sender's agent ID,** read `senderTaskId`. Claude Code sets it, and it is absent for a cross-session peer.

**If you need the sending session's permission class,** read `fromMode`, which is `bypass` or `prompting` and requires Agent SDK v0.3.234 or later. Claude Code consults it in the receiving session when it applies the inbound controls.